Zoom Rivet, the official client library for the Zoom API, handles three chores that are manual with Zoom's OpenAPI specs, according to the OpenAPI reference in the partner-built Zoom plugin for Claude (anthropics/knowledge-work-plugins). For authentication it provides automatic token management, for pagination it has built-in helpers, and for rate limiting it has built-in retry logic. With the OpenAPI specs, the developer must handle auth, pagination and rate limiting by hand.